**Q: Our test suite is green on Claude Sonnet 5 and Claude Opus 5.5. Does that prove our history handling is safe for Claude Opus 5.6?**

No. Claude Opus 5.6 applies a prefix check: when a request returns a thinking block, the Claude API verifies that the system prompt, tools, and messages before it are unchanged, and by default it returns a 400 error if they changed. Your current models can hide the problem. On Claude Opus 5.5 and Claude Sonnet 5.5, a request with edited earlier turns might return no error. On Claude Opus 5, 4.8, 4.7, 4.6, 4.5, 4.1, and Claude Sonnet 5, the check doesn't run at all. Code that edits earlier turns can therefore pass your tests today and break once the model ID becomes `claude-opus-5-6`.